There is nothing to switch back to on the machine of a plumbing-dispatch startup's cofounder. He installed the `ant` CLI only to manage the company's Claude Console organization, so the `admin` profile from his sign-in is the sole entry, and it is still marked active now that he has finished.

An `org:admin` sign-in makes its profile the active one, and clients that use the active profile, the `ant` CLI among them, can run as an admin while it stays that way. With no other profile available, the cleanup is:

```bash
ant auth logout --all
```

The command revokes the tokens on the server and removes every profile and credential, so `admin` doesn't remain active. It suits his case because he has no other profile to lose. Someone with a second profile would reactivate that one instead. He also closes the shell or unsets `ANTHROPIC_AUTH_TOKEN`.